**Which URI schemes can I use when my MCP server exposes resources? Is there a fixed list?**

There is a short standard list, but it isn't closed. In the Model Context Protocol (MCP), a resource is data that a server shares as context for a language model, and every resource is identified by a URI. Specification version 2026-07-28 defines standard schemes for three cases: `https://` for something available on the web, `file://` for things that behave like a filesystem, and `git://` for Git version control integration.

You are always free to go beyond these three and use a custom scheme that fits your data better. A custom scheme must conform to RFC 3986, the URI standard, and should be designed with the guidance on the standard schemes in mind.